A logistics company has written down its method for reviewing shipping quotes. Engineers use Claude Code, dispatchers use claude.ai, and the customer portal calls Claude from a backend, so the platform lead wonders whether one kind of packaging suits all three. Agent Skills, which bundle instructions, metadata and optional resources for Claude to load on demand, are available across Claude's agent products: the Claude API, Claude Code, claude.ai and Claude Managed Agents.

Delivery differs by product. The Claude API takes custom Skills through the `/v1/skills` endpoints, Claude Code reads directories on disk, and claude.ai accepts zip uploads. Managed Agents attaches them in the agent's `skills` array or loads them from a GitHub repository mounted on the session.

If the portal runs on a cloud platform that offers Skills, the Claude API details carry over, apart from exceptions in sharing scope and per-platform availability.